An IT administrator named Osei changes his organization's policy while a developer's Claude Code session is still running, and a tool registered by the developer's own plugin drops out of the session's tool list. Osei wonders whether a loop already in progress could keep using it.

Claude Code's built-in sec-default mod closes that gap. On the `tool.call`, `tool.run` and `prompt.submit` events, it refuses a call of a registered tool that its `tool.list` row left out of the engine's newest raise of that event, whoever makes the call. Removing the tool from the listing is not enough for two reasons: a loop can hold an older tool pool, and the plugin's own `tool.call` hook answers ahead of the permission check.

The model's other calls pass. sec-default remembers each one until it is allowed or until the person's next prompt.